# Glossary: Access Terms for Claude Platform Workspaces

**Default workspace.** The workspace that every Claude Platform organization has. Renaming, archiving and deleting it are all impossible. It keeps no member list, since a member's organization role decides access to it.

**Workspace-scoped key.** A Developer API key tied to one workspace. Resources outside that workspace are out of its reach.

**Organization-scoped key.** A Developer API key whose scope is the organization. Each Claude API request made with it sends a workspace ID header, which selects the workspace for that request.

**Workspace role.** The permission set that a member holds in one workspace. The same person can hold different roles in different workspaces. There are five:

- *Workspace User* can use the playground and nothing else.
- *Workspace Limited Developer* creates and manages API keys and uses the API, with some limits in the Claude Console interface.
- *Workspace Developer* creates and manages API keys and uses the API.
- *Workspace Admin* manages the workspace's settings and members.
- *Workspace Billing* views the workspace's billing information and is inherited from the organization billing role.

On Claude Platform on AWS and on Claude Models on Google Cloud (Anthropic managed), these roles are not assigned. The cloud provider's identity and access management (IAM) controls who can call the API in a workspace.

**Add to workspace.** The Claude Console command that places a service account in a workspace. It appears on the Service accounts page (`platform.claude.com/keys/service-accounts`), in an account's menu and on the account's own page. Filtering that list by workspace reveals which accounts a workspace contains. Two kinds of people can use the command: organization admins, and organization developers who are Workspace Admins in the target workspace. The Workspace Admin role alone is not enough.